**Q: Is writing to Claude's prompt cache free, or at least the same price as normal input?**

Neither: cache writes cost more than base input tokens. With prompt caching on the Claude API, the write price depends on the TTL, the lifetime of the cache entry. Tokens written with the 5-minute TTL cost 1.25 times the base input price, and tokens written with the 1-hour TTL cost 2 times that price. Claude Sonnet 5.6 shows the math: base input is $2 per million tokens, 5-minute writes are $2.50, and 1-hour writes are $4. The savings come from cache hits, which are $0.10 per million tokens on that model.